The setup script at a furniture maker hard-codes the key name `main-key`, because every earlier project used it. A developer is about to rerun that script to make a company-held key for a Claude-based assembly-instruction writer, in a vault that already contains `main-key`.

Running it unchanged wouldn't produce a separate key. When `az keyvault key create` receives a name that is already in use in the Azure vault, it adds a new version to the existing key. A customer-managed encryption key (CMEK) for Claude therefore needs a `--name` that no other key in the vault has:

```bash
az keyvault key create \
  --vault-name <your-vault-name> \
  --name claude-assembly-writer \
  --kty oct-HSM --size 256 \
  --ops wrapKey unwrapKey \
  --tags anthropic-org-<ORGANIZATION_UUID>=true
```

This example creates an AES key, which requires a Premium vault, and `<ORGANIZATION_UUID>` is the Anthropic organization ID in lowercase.